**A successful removal that left everything behind**

Grace is resetting a loaner laptop for the IT desk. She removes a Claude Code plugin, the command succeeds, and yet the message lists saved items that are still on disk.

This happens when Claude Code removes the plugin from a scope and then can't read the list of installed plugins back. The plugin may still be installed at another scope, so its options, secrets and data directory, `~/.claude/plugins/data/<id>/`, all stay. The uninstall itself still succeeds. The message says what stayed and how to delete it, so Grace can follow those instructions to finish.

Her reset script can detect the case by adding `--json`:

```bash
claude plugin uninstall formatter@my-marketplace --json
```

The result carries `savedKept: "install_records_unreadable"`. The `savedKept` field requires Claude Code v2.1.282 or later.